**Worked Example: Drafting a Safety Halting Plan**

Suppose a writer is preparing a blinded Phase 3 drug protocol with the FDA clinical protocol template from the clinical-trial-protocol skill in the anthropics/healthcare GitHub repository. The trial plans an interim analysis, so Section 9.4.6, Planned Interim Analyses, is filled in and not marked not-applicable.

The writer first records the type and timing of the interim analysis and the halting guidelines. The draft names who performs the analysis and who reviews it, says whether they are unblinded, and explains how blinding will be preserved.

Next come the safety findings that would temporarily suspend enrollment and/or use of the study intervention until a safety review is convened, whether routine or ad hoc. The template offers four example triggers, where AE means adverse event and SAE means serious adverse event:

- the number of SAEs overall
- the number of occurrences of a particular type of SAE
- severe AEs/reactions
- increased frequency of events

Suppose the writer chooses occurrences of a particular type of SAE. The draft must then say how far the halting rule reaches: the entire study, specific study arms, participant subgroups, or other components of the study.

The handling of adverse event data is described in Section 9.4.4, Safety Analyses. Adopting the template's examples there, the writer codes AEs with the Medical Dictionary for Regulatory Activities (MedDRA) and counts each AE once only for a given participant. Severity, frequency and relationship to the study intervention are presented by System Organ Class (SOC) and preferred term groupings. Each AE is reported with its start date, stop date, severity, relationship, expectedness, outcome and duration.